A fitness-coaching startup has staging and production servers, and a new hire suspects that staging is calling Claude with the wrong credential. The team keeps a spreadsheet that maps credentials to workspaces, but nobody trusts it.

The Claude API answers this in its response headers. `anthropic-organization-id` holds the ID of the organization that the request's credential belongs to. `anthropic-workspace-id` holds the ID of the workspace that the credential resolved to:

```
anthropic-workspace-id: wrkspc_01AbCdEfGhJkLmNpQrStUvWx
```

The new hire sends one request from staging, reads both headers, and compares them with the values that production returns. Matching workspace IDs mean that both servers' credentials resolve to the same workspace.

The `anthropic-workspace-id` response header is present even when the workspace is the organization's default workspace, so the check needs no special case for the default.